`awsAuthRefresh` and `awsCredentialExport` are two helper script settings that Claude Code, Anthropic's terminal coding tool, added in version 1.0.53 for refreshing AWS tokens. They differ in where the work happens. `awsAuthRefresh` is for foreground operations, such as `aws sso login`. `awsCredentialExport` is for background operation and works with an STS-like response.